How does a parallel subagent signal that it is done, and hand over its results in the same step? Anthropic's orchestration mode example, a Python program on the Claude API running `claude-opus-5-6`, gives it a closing tool call. The subagent investigates its single subtask first and makes that call exactly once afterward, which ends its task. Results delivered this way arrive as structured JSON, not as paragraphs of prose. The custom tool is named `report_findings`, and its description tells the model:

```python
"Call this exactly once, when you are done investigating; it ends your task."
```